**ShipHero MCP prerequisites? I assume my account needs API access turned on first.**

Correct. The ShipHero MCP plugin, which links Claude to ShipHero, works by connecting to the ShipHero Public API. Its listing in the Claude marketplace states the requirement directly: "Requires a ShipHero account with API access enabled." That makes two conditions. You must have a ShipHero account, and API access must be enabled on that account. Check both before you add the plugin to Claude. After that, you sign in using your ShipHero credentials to authorize the connection.